**Pass the credit token through untouched**

Between a refusal and its retry, a credit token may travel through a queue, a cache or a text field in the application. Any step that edits the value or clips its end makes the retry fail. Fallback credit, in beta on Claude Platform, expects the same value that it handed out with the refusal. A damaged token is answered with a 400 `invalid_request_error` reading `fallback_credit_token: invalid or malformed`. If the original value is still available, resend that. Otherwise, run the retry with no token.